A Linux systems programmer keeps a carefully chosen build of ripgrep, the search program invoked as `rg`, on her workstation. She would like code searches in Claude Code to run through that same copy, and she has been considering hunting down the bundled binary and swapping it by hand.

No file surgery is needed. Claude Code includes its own `rg`, and the environment variable `USE_BUILTIN_RIPGREP` selects between the two. Setting it to `0` makes Claude Code use the system-installed `rg` instead of the included one:

```bash
export USE_BUILTIN_RIPGREP="0"
claude
```

The assignment prints nothing on success, so `echo $USE_BUILTIN_RIPGREP` in the same shell confirms the value. That export lasts for the terminal session. To keep the choice, she can add the line to `~/.bashrc` or put `"USE_BUILTIN_RIPGREP": "0"` under the `env` key in `~/.claude/settings.json`.